**Q: I have a signed JWT for my service. What exactly goes in the token request so I can call an MCP server?**

Under the OAuth Client Credentials extension for the Model Context Protocol (MCP), your client sends `POST /token` to the authorization server with four parameters:

```
grant_type=client_credentials
client_assertion_type=urn:ietf:params:oauth:client-assertion-type:jwt-bearer
client_assertion=<signed JWT>
resource=<MCP server URI>
```

The grant type stays `client_credentials` even though the proof is a JWT. The signed token goes in `client_assertion`, `client_assertion_type` identifies it as a JWT bearer assertion, and `resource` holds the URI of the MCP server. The authorization server replies with an `access_token`. Your client uses that access token as the Bearer token in its MCP requests.